An organization that has used Claude Platform for a while and then sets up its own key shouldn't expect older data to move under that key. The dividing line is the moment the key takes effect: whatever was written earlier keeps Anthropic's encryption. Snapshots and backups inherit the customer's key. Both behaviors belong to customer-managed encryption keys (CMEK).